`anthropic_beta_memory_store` is a resource in the Anthropic Terraform provider. It manages a `memory_store`, which is a named container for agent memories, scoped to a workspace. A store becomes available to an agent when it is attached to a session via `resources[]`. The attachment mounts the store as a directory, and the agent can both read from that directory and write to it.